**What a moderation team must be able to show**

When a listing or ad is rejected, its reviewers should be able to point to the rule involved, the assertion within it, and what was expected compared with what was found. A rerun on unchanged input should reach the same decision. After a policy update, the old and new rules should exist as versions that can be diffed and replayed. These three properties form the "what production needs" list in "Content policy enforcement with Claude", the Claude Cookbook's moderation guide.